**Finding a Claude for Government setting without knowing where it is**

An admin who remembers what a Claude for Government setting does, but not its exact name or location, can look it up by its description, and the name works as a search term too. The lookup leads straight to the setting. This way of locating settings is the search box on the Config page, which release 2026.08.28.1 introduced.